A developer at a travel booking site writes a Python script to print what Anthropic has recently flagged for review. She sets the limit to 100 and is surprised to see more than 100 lines. Her script calls the Safety Cases API, a beta part of the Compliance API. On the Claude API it authenticates with a Console Admin API key, held here in `ANTHROPIC_ADMIN_KEY`:

```python
import os
import anthropic

client = anthropic.Anthropic(api_key=os.environ["ANTHROPIC_ADMIN_KEY"])

cases = client.beta.compliance.review.cases.list(
    updated_at_gte="2026-11-23T18:15:34Z",
    order_by="updated_at",
    order="asc",
    limit=100,
)

for case in cases:
    print(case.id, case.status.type, case.updated_at)
```

Nothing is wrong. The Python SDK fetches further pages automatically while `for case in cases:` runs, so `limit` is the size of each page and does not cap the total. The call returns Safety Cases, Anthropic's cases about flagged messages, that opened, closed, or got a Safety Notice since the given time, in ascending `updated_at` order.